**Two working keys for a while**

For a period after a change, a platform on Claude Models on Google Cloud (Google managed) has both a new encryption key and an older one to keep working. The older key can't be shut off before it expires, because Anthropic still depends on it for stored data. The new one got there by being created and then saved in the same manner as a new bucket. That is how a key is replaced in Enterprise Frontier Safeguards (EFS), a beta feature.